**Q: My PreToolUse hook logs every Bash call in Claude Code, yet a skill ran a shell command while loading and nothing was logged. I thought PreToolUse caught all shell commands?**

PreToolUse runs only when Claude calls a tool. What you saw was an injected command: a shell command that passes a permission check and runs while a skill loads. PreToolUse doesn't fire for those.

To log or block injected commands, add a PreSkillShellCommand hook. That event can block a command, by exiting 2 or returning `permissionDecision: "deny"`, but it can't approve or change one. Keep your script on both events. In auto mode, a command that would otherwise need approval doesn't run while the skill loads, and Claude can run it afterward as a tool call, which fires PreToolUse instead.